An IT administrator at a university is writing a first Terraform configuration to list the Slack channels where Claude is set up. Two identifiers for the same workspace are on her screen, and she is unsure which to paste in and whether anything else must be filled in.

In the Anthropic Terraform provider, the `anthropic_beta_claude_tag_slack_channels` data source has exactly one required argument, `slack_workspace_id`, a String. It takes Slack's own identifier for the workspace, the value found in the channel object's `slack.workspace_id`. It does not take the workspace object's `id`. Slack's workspace identifier starts with `T`, such as `T0123ABCD`, which makes it easy to recognize.

```hcl
data "anthropic_beta_claude_tag_slack_channels" "campus" {
  slack_workspace_id = "T0123ABCD"
}
```

The other arguments (`betas`, `include_inherited`, `max_items` and `slack_channel_id`) are optional.